# What the APIs leave to your code in Claude Enterprise spend automation

The Spend Limits API, which is available only to Claude Enterprise organizations, and the Usage and Cost Analytics API supply data and actions. Several judgments remain with the caller. Check each one before scheduling a job.

**The approval rule.** A job that handles members' requests for higher limits has three stages. It lists the open ones, in Python with `client.beta.organization.spend_limits.increase_requests.list(status=["pending"], limit=100)`. It applies your organization's policy. It then approves or denies each request. The middle stage is yours to write. One workable rule approves automatically when the member's current `amount` sits below a threshold and routes larger caps to manual review.

**The meaning of "close to the limit".** No server-side filter selects members near their cap. Take the rows from `GET /v1/organizations/spend_limits/effective`, and for each positive cap calculate `period_to_date_spend / amount`. Flag results at or above your threshold. With a threshold of 80 percent, a member who has spent `"42000"` against a cap of `"50000"` is at 84 percent and gets flagged. Skip the division for the two special caps: `null` is unlimited, and `"0"` is treated as already at-limit.

**The handling of unfinished days.** Cost figures for recent days in the Usage and Cost Analytics API can still change, and the last day of a range might be only partly counted. For a week-over-week comparison, move `starting_at` and `ending_at` back by 1 day each to exclude it. A range of `2026-06-09T00:00:00Z` to `2026-06-23T00:00:00Z` becomes `2026-06-08T00:00:00Z` to `2026-06-22T00:00:00Z`.

**Coverage.** Both APIs paginate with an opaque cursor, so set an explicit `limit` and read every page.